A corporate development manager needs a quick profile of a possible acquisition target and wants to know which facts will be collected, since the target might be public or private. Under the `/one-pager` command of the Investment Banking plugin in Anthropic's anthropics/financial-services repository, Claude researches a set list of data for the company strip profile, a one-page company summary.

The list starts with the company overview (HQ, founded, employees, leadership) and the business description and positioning. Next come key financials, meaning revenue, EBITDA, margins and growth, followed by valuation metrics: market cap, EV (enterprise value) and multiples. Claude also researches recent developments and news. The last item, top shareholders, applies to public companies, so it belongs in the research when the manager's target is publicly listed.